**Claude Mythos vs. Claude Fable: different models?**

No, they are two packages of the same underlying model in Anthropic's Mythos class. What differs is who each package is for.

Claude Mythos is for trusted organizations handling dual-use cybersecurity and biology work. It is available only to organizations under Project Glasswing. Claude Fable is packaged with additional safeguards that make the model safe for use by the general public.

One condition applies to both: Anthropic's July 24, 2026 model selection article said that Claude Mythos and Claude Fable each require limited data retention so they can be used safely.